**`tool_result` blocks: one per call, one message for all**

A `tool_result` block carries a tool's output back to Claude on the Claude API, answering a `tool_use` block, which is Claude's request to run a tool. The client rule is the same whether an assistant turn holds one `tool_use` block or several. Each of them gets a matching `tool_result`, all those results go into a single user message, and the conversation then continues with the next request.